A web search worded around "latest" or "most recent" is one way for Claude to find the newest quarter a company has reported. Two suggested patterns use the company's name, `[Company name] latest earnings results` and `[Company name] most recent quarterly earnings`, and a third uses the ticker, `[Ticker symbol] earnings latest quarter`. The three patterns are given in the earnings-analysis skill's workflow, in Anthropic's GitHub repository anthropics/financial-services.